Deleting the whole chat is how a home-brewing companion currently handles a Claude API 400 `invalid_request_error` reading "The block is bound to a different conversation." Brewers lose their batch discussion each time. The error concerns a returned thinking block (the model's earlier reasoning) that failed the prefix check, and the chat can be rescued in two ways.

**Use the beta setting.** Send the `thinking-binding-controls-2026-08-01` beta header with this value on the retry and on every later request in that conversation:

```json
"thinking": {
  "type": "adaptive",
  "block_binding": {"prefix_mismatch_behavior": "drop_block"}
}
```

On Claude Sonnet 5.5 and Claude Haiku 5.5, `block_binding` works only with the `adaptive` type.

**Remove the blocks in code.** Strip the block that the error names, plus every `thinking` and `redacted_thinking` block after it, in that message and in all later messages. Retry, and leave those blocks out of later requests.